**Q: Could someone on my team slip an unapproved MCP server into a session by updating it after it starts?**

Not while `allow_mcp_servers` is off in a `limited` cloud environment. Claude Managed Agents (beta) then checks each MCP server's host against the environment's `allowed_hosts` list. At session creation, the request is rejected if a server's host is not listed. The same check runs when a session update changes `mcp_servers` (Java, PHP: `mcpServers`; C#: `McpServers`; Go: `MCPServers`), so a later update faces the same test.

Off is the default. To approve a server that you operate or trust, add its host to `allowed_hosts`, keeping in mind that the host then becomes reachable from code in the sandbox too.